A travel writer is plotting an overland journey from Tbilisi through Yerevan and Baku, then on to Almaty, Bishkek and Samarkand. He tidies his daily notes with an AI assistant, and he has packed extra notebooks on the assumption that it will be out of reach for most of the trip.

His route stays within countries where Claude can be accessed. In the Caucasus, those are Armenia, Azerbaijan and Georgia. In Central Asia, they are Kazakhstan, Kyrgyzstan, Tajikistan, Turkmenistan and Uzbekistan, so side trips to Dushanbe or Ashgabat would also be in supported locations. If he extends the journey across another border, the way to check is to find that country's name in the Claude Help Center article "Where can I access Claude?", which lists every supported location individually.